When stock on hand and units already on order add up to more than the reorder target, subtracting them from the target gives a number below zero. That result signals that there is already enough stock. The item belongs on the no-action list, and the negative figure is never returned as an order quantity. Anthropic's small-business plugin gives Claude this rule in its inventory-planner skill, among the adjustments applied after the raw reorder quantity is calculated.